**Approved channel went quiet after the Claude Tag lockdown. It's shared across our Slack Enterprise Grid. Related?**

It could be. The steps that turn Claude Tag off by default might turn Claude off in an approved channel when that channel is shared across a Slack Enterprise Grid. Having enabled the channel first through the Claude Tag API (beta, Claude Enterprise organizations only) doesn't rule this out.

Those steps are the ones where an organization owner turns off **Enable Claude Tag in Slack** and stored `true` values of `enabled` are cleared on workspaces and unapproved channels. For limiting a Grid's shared channels, see "Limit Claude Tag to specific channels" in the Claude Tag documentation: https://claude.com/docs/claude-tag/admins/restrict-access#limit-claude-tag-to-specific-channels.